The Claude Pro plan is a paid plan for the Claude chat experience, and it is meant for individual consumers. It is currently offered only in certain supported locations, so availability depends on where a person lives. Pro is not the plan for an organization that wants to use Claude with a team; that need is covered by the Team and Enterprise plans.